Batch transcription and live media are different workflows, and treating them as one is a frequent error when building Zoom bots. That warning comes from the partner-built Zoom plugin for Claude, published in Anthropic's `anthropics/knowledge-work-plugins` GitHub repository. It appears under the Common Mistakes heading of the plugin's `/build-zoom-bot` skill, which guides work on meeting bots, recorders, and real-time media workflows.